**Am I right that every enrollment through Common Room contact-actions needs me to pick a sender?**

Only some do. According to the contact-actions skill, enrollment in Apollo, HubSpot, Groove, Nooks, Outreach, Salesloft or Gong needs a sender. Zoom Engage sends as the seller by default, and HubSpot workflows take no sender at all. A Salesloft AI email task, which is a RoomieAI email that its owner reviews and sends, needs the Salesloft user whose queue gets it. Exports have a related requirement: export_to_crm to Salesloft or Outreach needs the Salesloft user or Outreach mailbox who will own the people.